Tomás, a student building a course scheduling app, wants Claude Code to confirm that no leftover debug statements remain before it calls a task finished. He has been grepping by hand afterward and wants to know what an automated checker would really do.

An agent hook, Claude Code's experimental hook type set with `type: "agent"`, does that investigation for him. When the hook fires, Claude Code spawns a subagent and gives it two things: the prompt Tomás wrote and the JSON input describing the event. The subagent can then use tools like Read, Grep, and Glob to open files and search for the statements.

The investigation has a limit. After up to 50 turns, the subagent returns a structured `{ "ok": true/false }` decision. Because agent hooks may change in future releases, command hooks are preferred for production workflows.